Three identical failures in a row showed up in the trace of a legal-citation checking agent, all within one turn. The first two consultations with the stronger model had worked, and every one after them came back empty of advice.

The agent uses the advisor tool on Claude's Messages API (beta, header `advisor-tool-2026-03-01`), through which the executor model doing the work calls an advisor model for guidance. Its definition included a limit:

```json
{
  "type": "advisor_20260301",
  "name": "advisor",
  "model": "claude-opus-5-6",
  "max_uses": 2
}
```

The error code `max_uses_exceeded` says that the turn has hit this `max_uses` cap. Any additional advisor call in that turn returns the same code, while the executor keeps working without advice. One turn can cover several requests, such as a resume after `pause_turn`, and earlier calls in the turn count. With a resumption token (Resumable Messages, beta), the cap applies per request instead.